**Can I ask for simultaneous lookups on just one request?**

Hi! Our travel bot on the Claude API shares a system prompt across lots of features, and I'd rather not touch it. Only the multi-city weather question needs Claude to fire several tool calls together. Does phrasing matter?

**Answer:** It does, and the individual user message is a valid place to encourage parallel tool use (multiple tool calls in a single response). Replace wording that tacks on a second task:

```text
What's the weather in Paris? Also check London.
```

with wording that joins the tasks:

```text
Check the weather in Paris and London simultaneously.
```

You can also name the behavior outright:

```text
Please use parallel tool calls to get the weather for Paris, London, and Tokyo at the same time.
```

Such phrasing makes parallel calls more likely; it is encouragement through prompting, not a request parameter.